**User-turn reminders and other hydration routes**

User-turn reminders carry periodic context in very long Claude conversations. They replace reminders formerly injected as prefilled assistant text, which Claude 4.6 and later models and Claude Mythos Preview reject on the last assistant turn with a 400 error. A more complex agentic system has two further ways to hydrate, or refresh, its context. It can do so during context compaction, or through tools that contain context, exposing them or encouraging their use according to heuristics such as the number of turns.